**Q: How does Claude Code actually talk to my JetBrains IDE? I assumed MCP, but `/mcp` lists nothing related to it.**

It is MCP. While the Claude Code JetBrains plugin is active, it runs a local MCP server named `ide`, and the Claude Code CLI connects to it automatically. Through that server the CLI opens diffs in the IDE's native diff viewer, reads your current selection for `@`-mentions, and lets Claude read inspection diagnostics.

You don't see it in `/mcp` because it is hidden there: it has nothing to configure. The server still matters to organizations that allowlist MCP tools with a `PreToolUse` hook, since they need to know that it exists.